Placing a finished widget on an iPhone Home Screen starts with touching and holding the Home Screen. From there the path is Edit > Add Widget > Claude, followed by a swipe to Widgets and a tap on Add Widget. Tapping Choose then lets the user select their own widget. Anthropic gave this sequence on December 14, 2026 for Claude Home Screen widgets, which were in beta and need iOS 26.4 or later on iPhone.